For a seminar paper, a public health graduate student wants evidence that AI screening of medical records has moved past small trials. He finds two different patient counts for the same Texas project and wonders how to cite them.

Both appear in Anthropic's case study on Qualified Health and the University of Texas System, each with its own wording. One says that a "1 million+ patient population" at The University of Texas Medical Branch (UTMB) is now being screened by protocols built on Claude to identify candidates for intervention. The other says that, with Claude, Qualified Health and the UT System screen a 2 million patient population to identify candidates for life-saving interventions. The student should keep each number with its subject: more than 1 million for UTMB, and 2 million for Qualified Health and the UT System. The platform doing the screening was built with Claude Sonnet 4.5.